**A listed key that has signed nothing yet**

An entry can appear in `log_keys` of the beta Access Transparency transparency log before any checkpoint bears its signature. That key is waiting to replace a current signer, and it takes over new checkpoints at a cutover. Meanwhile the key it replaces is not dropped from the Compliance API's key set afterward, so checkpoints your organization stored earlier can still be verified. This sequence of listing first, cutting over later and retaining earlier keys describes a planned key rotation.